An engineer at an e-learning company wants an agent to bump outdated dependencies and leave the change ready for a colleague's review. She is writing the agent's instructions and needs to know the order of steps and which credential covers each.

The pull request workflow in Claude Managed Agents (beta) has three steps. First, the agent edits files in the repository mounted as a `github_repository` session resource, which is a clone inside the container. Second, it pushes the branch via `bash`. Anthropic's git proxy authenticates that push using the resource's `authorization_token`. Third, it creates the pull request with the GitHub MCP server's `create_pull_request` tool, authenticated via the vault.

The vault holds the GitHub MCP OAuth credential and is attached through `vault_ids` when the session is created. Her instructions should follow that order: edit, push with `git`, then call `create_pull_request`.